**What do I set to enable preserved thinking? I've been hunting for a switch in my Messages API request and in my Managed Agents setup.**

You don't need to enable it. On a Claude model that supports preserved thinking, such as Claude Opus 5.5 or Claude Sonnet 5.6, the feature is always on, and that holds for the Messages API and for Managed Agents alike.

Preserved thinking decides which thinking blocks from earlier turns the model can use once your code returns them. Your part in a Messages API integration is to send assistant turns back exactly as the API returned them and to only add to the conversation. On these models, the usable blocks remain in context and are billed as input.